**What Anthropic announced on December 9, 2026 for long MCP calls**

On December 9, 2026, Anthropic's changelog carried an entry about long calls to MCP servers in Claude Managed Agents. It said that a server could now run such a call as a background job, for as long as 24 hours, while the agent carried on with its work. The feature announced that day is named MCP Tasks, and it was released as a beta.